# Design note: when Users page changes apply in Claude for Government, and whether they last

Changes that an organization owner makes on the **Users** page of Claude for Government act quickly, but several can later be undone by something else. An owner should consider both timing and durability.

## Timing

A role governs what a person can do in the admin portal. Picking a new value in the **Role** dropdown on a user's card applies it immediately, and a person promoted to Owner needs only a refresh to open the admin portal.

A seat tier governs models and usage, and a tier change lands on the user's very next request. Models outside the new tier's allowed set become unavailable to that user straight away. Usage counters survive the move and are judged against the new tier's limit from that next request onward.

## Durability

For users whom the organization's directory provisions, provisioning can replace a role or seat tier that an owner chose by hand, even when the chosen tier was **Unassigned**.

Group mappings are one specific case. When a user belongs to a directory group that is mapped to another seat tier, the mapping moves the user back onto that tier. The mapping, or the user's groups, has to be changed before the manual edit.

**Sign out everywhere**, found in the **…** menu on each card, has a different limit. It terminates every open session in the browser and in Claude apps across all of the user's devices, yet nothing stops the person from signing in again unless their account is deactivated.